Each month Tomasz, a freelance data analyst on Claude Pro, sees an extra charge on his bill and can't tell which work his subscription covered and which he paid for on top. He has been guessing from memory.

The extra charge comes from usage credits, the pay-as-you-go usage at standard API rates that starts after a Pro, Max, or Ultra plan's included limits are used up. The usage dashboard in Settings > Usage shows his consumption in real time and clearly distinguishes included plan usage from usage credit consumption. Tomasz can also monitor his month-to-date usage credit costs while the month is still running, and review his usage history to see past consumption patterns and plan future work around them.